**Q: Do I have to tell prospects to create a Claude Platform organization first, before sending them to approve Linked billing?**

It isn't required. When the signed-in Claude account belongs to no Claude Platform organization, the Linked billing approval page offers **Set up Claude Platform**. That option opens the Claude Console, where the person creates an organization, and then brings them back to the approval.

Creating the organization is not the same as setting up billing, though. Until the new organization has billing set up, requests billed to it get the error `user_profile_not_billable`. Plan for that error with new customers, and tell them billing setup is still needed. Linked billing, in which the customer's organization pays for your app's usage, is in beta on the Claude API.